**Q:** Bit lost here! My Claude Java code mentions `JsonField`, `JsonSchemaLocalValidation` and `StreamResponse`, and I can't tell whether I need some extra JSON or HTTP library for them.

**A:** They ship inside the Claude API Java SDK, so no separate library provides them. `JsonField` and `JsonSchemaLocalValidation` are in `com.anthropic.core`, along with `JsonValue`. `StreamResponse` is one level deeper, with the full name `com.anthropic.core.http.StreamResponse`:

```java
import com.anthropic.core.JsonField;
import com.anthropic.core.JsonSchemaLocalValidation;
import com.anthropic.core.JsonValue;
import com.anthropic.core.http.StreamResponse;
```

If you prefer wildcard imports, remember that `com.anthropic.core.*` picks up the three JSON types only. `StreamResponse` still needs its own line with the `http` segment.